**Steps to add SSO to self-hosted Claude Managed Agents?**

*Short version, please. We have an OIDC provider already.*

Adding single sign-on to a self-hosted Claude Managed Agents server takes three steps:

1. In your OpenID Connect (OIDC) identity provider, register the server as an API. Give it an identifier, for example `api://cma-server`, and have your clients request tokens for that identifier.
2. In the server's settings file, describe the provider in a new entry under `auth.issuers`. The identifier from the first step goes in that entry's `audiences` list.
3. Restart your servers, then check that sign-in works.

One caution applies to step 2. Providers such as Google and GitHub Actions use one issuer URL for all their customers, so their `roles` entries need stricter rules to keep outsiders out.